**An HTTP 200 on a failed connector load**

A developer writes an alert that fires when Claude for PowerPoint cannot fetch a user's connectors, triggering on any HTTP status other than 200. Users report missing connectors, and the alert stays quiet.

In Claude for M365 telemetry sent to a custom OpenTelemetry collector, the root span `agent.query` carries `mcp.fetch_http_status`, the HTTP status of the last response received while reading the list of the user's Claude account connectors. It can be 200 even when `mcp.fetch_status`, the outcome of that read, is `error` or `timeout`. The 200 then comes from an earlier page of the list or from a response the add-in could not read. The attribute is absent when the status is `not_attempted` or `no_auth`, and when no response arrived.

The alert should test `mcp.fetch_status` and use the HTTP code as supporting detail.